So that exporting the artboards of one canvas page yields exactly one document, a lesson's Design canvas keeps documents apart. An artboard is one printed sheet, and every artboard of the Group A worksheet sits on a canvas page plainly named "Group A worksheet", while a plan built as Design pages sits on "Teacher plan". On opening, the canvas shows the page of the first document. Claude is given this arrangement by Anthropic's `k12-lesson-differentiation` skill.